**Claude keeps calling `wait` after my job completed**

*All the output went out in a running result. I then closed the call with a `completed` result and no `content`. The API took it without complaint, so what's wrong?*

The request is valid: the Claude Messages API accepts a `completed` result with no `content`. The catch is that Claude might then call `wait`, the tool it uses with async tools when it has nothing to do until a result arrives, expecting more output.

When a running result already carried the last output, end the call with a final result that has a short line of text:

```json
{
  "type": "tool_result",
  "tool_use_id": "toolu_01",
  "content": "Job 12 has finished."
}
```

A final result doesn't need a `status`. Send nothing more for that call afterwards.